**Term study: the "added entry" in Claude Tag repository updates**

Several checks in Update Bundle Repositories apply only to added entries, so the definition deserves attention. The endpoint belongs to the Claude Tag API, a beta for Claude Enterprise organizations only (header `experimental-claude-tag-2026-10-21`). It edits a Bundle's write access list, `repositories`, and its read-only list, `read_only_repositories`.

**Definition.** An entry counts as added when a read made now wouldn't return it in that same list. The comparison is with the present, not with the Bundle's history. Replacing `acme/*` with `acme/api` is therefore an addition, although it narrows access. Sending a name that only an earlier read returned is an addition too.

**Why names go stale.** Get Bundle Repositories reports whatever names GitHub has at the moment of the request. Rename a repository or a GitHub organization, and the entry reads differently next time.

**Checks on an added entry.**

- It must be in a connected GitHub organization.
- When it names a single repository, the GitHub App must reach that repository.
- In a request carrying one list only, it can't cover a repository that the Bundle holds in the other list. Moving `acme/site` from read-only to write access takes both lists:

```json
{
  "repositories": ["acme/site"],
  "read_only_repositories": []
}
```

**Former names.** The API normally refuses these. A renamed repository gives `400` with `repository_renamed`, and one transferred to another connected GitHub organization can give the same error. The old `owner/*` entry of a renamed GitHub organization gives `repository_not_available`. Exceptions exist when something else has taken the name, and an accepted former name can then grant access to a different repository.